**Q: A colleague says she declined a Microsoft 365 tool call in Claude Desktop, but I can't find it among our `builtin_m365_call` events. Did logging drop it?**

Nothing was dropped. Claude Desktop on 3P creates a `builtin_m365_call` audit event only for approved calls to the local Microsoft 365 connector, so a call that the user declines never produces one.

The refusal is recorded elsewhere. Look in the session's telemetry for a `tool_decision` event whose `decision` value is `reject`. If you want a view that covers both approved and declined calls, you need both event types: `builtin_m365_call` for the approvals and `tool_decision` for the rejections.